**Q: I'm brand new to this and sketching an app that sits inside Zoom calls. What can the Zoom Apps SDK actually see and control?**

The zoom-apps-sdk skill in the Zoom plugin for Claude sorts the Zoom Apps SDK's features into groups. Context APIs return information about the meeting, the user and the participants. Meeting Actions let your app share itself, invite participants and open URLs. Media Controls cover virtual backgrounds, listing cameras and controlling recording. With UI Controls, the app can expand, show notifications and pop out. Events let your code react to meeting state, participants, sharing and more. The remaining groups are Authorization, the Layers API, Collaborate Mode and App Communication.